**What kinds of limit can I put on a workspace?**

*Just getting started with workspaces in Claude Platform. I've heard they have "limits", but limits on what, exactly? Money? Traffic?*

Both. A workspace, which separates a project, environment or team inside your organization, accepts two kinds of custom limit:

- **Spend limits** cap the workspace's monthly spending.
- **Rate limits** restrict requests per minute, input tokens per minute, or output tokens per minute.

Their purpose is to protect against overuse and to keep resources fairly distributed among workspaces. If your worry is the bill at the end of the month, use a spend limit. If it's one workload sending too much traffic minute by minute, use a rate limit. Either kind can keep a workspace below the organization's limits but can't lift it above them.